A parent organization key, one that covers a Claude Enterprise parent and the organizations linked under it, can read the activities of a linked Claude Console organization with Enterprise Frontier Safeguards once the parent turns on the Compliance API. That access includes the organization's earlier activities. Turning the API on at the parent also starts activity recording for every linked organization. While the parent's Compliance API is off, activities that belong to the parent aren't recorded, for example the sign-ins and group changes of a linked organization's members.